**Can I roll a channel back to the old Claude in Slack?**

You can't. The earlier Claude in Slack is retired, and it appears as **Legacy (disabled)** in the **Claude Tag version** setting. Neither a Slack workspace nor a channel can be switched to that value. Rolling back wouldn't restore the old behavior anyway, since a workspace or channel still on Legacy gets a notice or no reply in channels rather than answers.

If your aim is to keep Claude Tag, the version shown as **New**, out of some places, use other controls. Each workspace and channel has an enable switch on its page, and an admin can limit Claude to specific channels.